Kenji is defining a data type for an internal dashboard that stores the result each time a workload identity federation rule is switched on for a workspace. He needs the exact field names.

The Claude API's Add Federation Rule Workspace endpoint, `POST /v1/organizations/federation_rules/{federation_rule_id}/workspaces`, returns a `FederationRuleWorkspace` object with six fields:

- `type`, which is `"federation_rule_workspace"`
- `created_at`, a date-time string for when the workspace was enabled for the rule, such as `"2024-10-30T23:58:27.427722Z"`
- `created_by_actor_id`, a string or null, identifying who enabled it
- `federation_rule_id`, the rule's tagged ID
- `workspace_id`, the workspace's tagged ID
- `workspace_name`, a string or null

Kenji should declare `created_by_actor_id` and `workspace_name` as nullable. The name is filled in when listing and is null in the response to this enable call.